Dmitri's engineering team syncs eight plugins from one GitLab repository into their Claude Team organization. One of them included an API key in a sample file. He has changed the key, which comes first because people may already have a copy, but earlier versions still hold the file.

For a synced plugin that shares its marketplace with other plugins, on Team or Enterprise, he deletes it and adds it back:

1. Remove the plugin's entry from `marketplace.json`, then sync the marketplace from **Marketplaces** in Claude's **Organization settings**.
2. Check that the plugin is gone from the **Inventory** tab or the **Plugins** page.
3. Add the fixed plugin back to `marketplace.json` and sync again.
4. Check its availability and any group settings.

Any outer plugin whose folder contains or contained this one needs the same replacement afterward.